**Review comments on a draft plan for a Claude API latency search**

The draft under review, for a measured search that compares many latency changes (levers) on the team's eval, read in full:

> Compare several models and caching. Measuring budget approved, so all paid levers will be tested. One lever skipped because our saved availability table lists it as unavailable.

**Comment 1: the plan is missing most of its contents.** A reader should learn what will run, the order, how long it takes, the price given as a range, and what they will have at the end. The lever list should cover everything that fits this workload's shape, anything the owner asked for by name, and any newer levers. Each exclusion needs its own line with the reason next to it.

**Comment 2: the skip rests on a cached table.** Please open the lever's current documentation page and confirm there that it is unavailable. A saved table is insufficient by itself. Excluding a lever is the single decision that the eval cannot overturn later.

**Comment 3: two decisions have been merged.** Approval to spend dollars and time on measuring does not set a cost limit per task. That limit has to be decided separately.

**Comment 4: paid levers cannot all be tested yet.** Nobody has named a per-task limit or said that speed is wanted at any price. Until that happens, paid levers get a price and a description without being measured. The exception is a pairing that could remain within the limit.